**I'm reading HTTP traces from our Claude Platform on AWS client. What should a correct URL look like, and how is the request signed?**

The URL follows this pattern, with your AWS region substituted for `{region}`:

```
https://aws-external-anthropic.{region}.api.aws/v1/...
```

Requests are signed with SigV4, the AWS request-signing scheme, and the service name used in the signature is `aws-external-anthropic`. That is the same string that starts the hostname, which makes it easy to remember. The region comes from `AWS_REGION` or from a constructor argument, and it has no default on Claude Platform on AWS. So in your traces, look for the `aws-external-anthropic` host under `api.aws`, your configured region in the middle, and a path that begins with `/v1/`.